**Q: There's plenty of sales software out there already. What gap did Vambe think it was filling in Latin America?**

The Claude Platform case study on Vambe, a Chilean conversational AI startup, describes mid-sized Latin American businesses as caught between two kinds of tools. Top-tier enterprise automation is too expensive and complex for them, while basic software cannot keep pace as they grow. As a result, sales teams spend entire days on repetitive questions instead of closing deals. The case study's examples are "What are your hours?", "Do you have this in stock?" and "How much does it cost?" Vambe set out to solve this with a platform that qualifies leads, schedules appointments and completes transactions directly within messaging apps.